`resp.Content` in the Anthropic Go SDK holds `anthropic.ThinkingBlock` items first and the final `anthropic.TextBlock` after them when a Claude API response was produced with thinking. The thinking blocks carry Claude's internal reasoning in `Thinking`, and the text block carries the reply in `Text`. A type switch on `block.AsAny()` prints both:

```go
for _, block := range resp.Content {
    switch b := block.AsAny().(type) {
    case anthropic.ThinkingBlock:
        fmt.Println("[thinking]", b.Thinking)
    case anthropic.TextBlock:
        fmt.Println(b.Text)
    }
}
```